**Q: My home folder is named edgar. I'm guessing Claude Code's privacy mod won't mistake that for the EDGAR tooling. Correct?**

Correct. A bare `edgar` does not count, because a person's name or home folder can be one. The mod refuses calls that pair the account's email address with a word declaring who is calling, and its `IDENTITY_WORD` list is more specific: `set_identity`, `identity=` (so `EDGAR_IDENTITY=` matches), `--identity` and `mailto=`. It also holds site words that catch an address given by position, as in:

```
Downloader("Acme", address)
```

Those site words are `sec_edgar`, `edgartools`, `browse-edgar`, `from edgar import`, `import edgar` and `sec.gov`.